**Comparing Two Moat Exercises in Anthropic's Founder's Playbook**

Two exercises in the Scale stage chapter of Anthropic's "The Founder's Playbook: Building an AI-Native Startup" use Claude to examine a startup's moat, meaning the accumulated depth that makes the business defensible. One looks at interaction data and the other at customer workflows.

| | Interaction data exercise | Workflow integration audit |
|---|---|---|
| Scope | The product's interaction data | The top ten customers |
| Material | A summary of what has been collected, for how long, and what is known about user engagement over time | Each customer's automations, the integrations it depends on, the team workflows running through the product, and the founder's estimate of its switching cost |
| Patterns Claude is asked to find | The three highest-signal behavioral patterns | The types of integration that create the deepest lock-in for this specific product |
| What follows | A feedback loop that turns each pattern into a systematic model improvement | Ideas for what to build or enable to deepen integration for customers currently at the surface |

The starting points differ. In the data exercise the founder feeds Claude a summary. In the audit Claude helps build the record, customer by customer, and is then asked to look across the group of ten.

The data exercise also ends with a piece of writing. Claude helps draft a one-page "moat narrative" meant to inform product marketing. According to the playbook, it explains how the data flywheel (the cycle of usage, feedback and improvement) operates, how long it has been spinning, and why a well-resourced competitor beginning today could not reproduce it in under two years.